**Briefing: the files that bar-prep-questions reads and writes**

The bar-prep-questions skill in the law-student plugin of Anthropic's claude-for-legal repository tailors bar exam practice using files kept under `~/.claude/plugins/config/claude-for-legal/law-student/`.

**The profile.** `~/.claude/plugins/config/claude-for-legal/law-student/CLAUDE.md` supplies the student's bar jurisdiction, exam format (NextGen, traditional UBE or state-specific), weak subjects and prep course. A missing exam format sends the skill to its exam-type gate, where Claude asks the student before continuing. A specified jurisdiction means that questions are labeled by the body of rules that governs them and that divergences are flagged explicitly. The weak subjects drive the mix in MBE (Multistate Bar Examination) mode: in the skill's example, a profile weak on Evidence and Civ Pro draws 60% of questions from those two. That weighting operates only within the subjects actually tested on the student's exam.

**The plan.** `~/.claude/plugins/config/claude-for-legal/law-student/study-plan.yaml` is written by the `study-plan` skill and loaded if it exists. When it schedules a session for today or names weak subjects to weight, bar-prep-questions honors it.

**The history.** A focused session of N questions on one subject, run with `--session <n>`, tracks performance and appends its results to `study-plan.yaml` under `session_history`, which lets the plan adapt. An entry looks like this:

```yaml
session_history:
  - date: 2026-05-08
    subject: Evidence
    type: bar-prep-mbe
    n_questions: 10
    score: 6
    weak_subtopics: [hearsay-exceptions, character-evidence]
    jurisdiction_mode: mixed  # or ube / state-specific
```

**The fallback.** Without a `study-plan.yaml`, the history goes to `~/.claude/plugins/config/claude-for-legal/law-student/session-history.yaml`, so future sessions can still be weighted appropriately.